**Q: One of my MCP servers asks for input halfway through a task. Can my code answer on the user's behalf, or check what the user answered before it goes back?**

Both are possible with the TypeScript Claude Agent SDK. An MCP server asking for user input mid-task is called an elicitation, and two hook events cover it.

`Elicitation` fires when the MCP server requests user input. A callback registered here can respond to the request programmatically.

`ElicitationResult` fires when a user responds to an MCP elicitation. Its callback can modify or block the response before it returns to the server.

Choose the first to supply the answer from code, and the second to inspect what a person submitted. Both events are TypeScript-only and aren't in the Python SDK.